Domain restrictions set at the organization level apply together with a web tool's own `allowed_domains` or `blocked_domains` list in Claude Managed Agents. For `web_search`, a result is returned only when both the organization's list and the tool's list allow it. For `web_fetch`, exclusion by either list produces an error result. That check covers the requested URL and also any URL that a redirect leads to. The organization's settings are on the Console's Capabilities page.